The C library on a Linux host affects which Claude Code build to preinstall for Claude Desktop SSH remote sessions, but it doesn't affect the build of the remote server (the SSH helper). On an aarch64 host with musl, for example, the server build is `linux-arm64` and the Claude Code build is `linux-arm64-musl`. An x86_64 host with glibc takes `linux-amd64` and `linux-x64`, and with musl it takes `linux-amd64` and `linux-x64-musl`. An aarch64 host with glibc takes `linux-arm64` for both. To learn the architecture and the library, run `uname -m` and `ldd --version` on the host itself.

```bash
HELPER_BUILD=linux-arm64
CODE_BUILD=linux-arm64-musl
```